**Worked example: from a thesis to a contact list with Grasp**

Grasp's listing in the Claude marketplace says that its connector lets a user move from a broad investment thesis to final insights, and claims that it surfaces opportunities no one else can. This example follows an analyst who has such a thesis about one industry and wants acquisition targets. It pairs stages of deal research from the listing with the tools whose names match them.

1. **Build the list.** Target, buyer and transaction lists are the starting point of what the listing calls end-to-end deal research. The table-building tools `grasp_create_table`, `grasp_import_table` and `grasp_compose_table` fit this stage.
2. **Refine it.** According to the listing, lists can be refined with structured research. The analyst asks Claude to add a research column, for which the connector has `grasp_add_research_column`, and `grasp_update_table` is available for changing the table.
3. **Keep track of jobs.** Two tools cover this: `grasp_check_job_status` and `grasp_cancel_job`.
4. **Analyse the candidates.** Financials and ownership are the two subjects of analysis that the listing names. It also offers company profiles, and `grasp_get_company` is the company lookup tool.
5. **Find the people.** Decision-maker contacts are part of the listed workflow, and `grasp_search_contacts` is the tool for contacts.
6. **Take the results out.** The listing includes querying and exporting data tables among the things that Grasp supports.

Grasp's documentation is reachable at any stage through `grasp_read_docs`.